**Security finding: open upstream allowlist on a shared MCP tunnel proxy**

*System.* The proxy in an MCP tunnel stack (MCP tunnels on Claude Platform, research preview). The proxy forwards requests to upstream MCP servers and validates each upstream address as a defense against server-side request forgery (SSRF). The deployment and addresses below are illustrative.

*Observation.* The shared environment's `config/mcp-proxy.yaml` contains:

```yaml
upstream:
  allowed_ips:
    - 0.0.0.0/0
```

The owners added it to reach one legitimate server at `203.0.113.20`, which lies outside the RFC1918 private ranges.

*Impact.* `0.0.0.0/0` switches SSRF protection off completely. It should be avoided outside local testing, and this environment is not a local test.

*Remediation.* `upstream.allowed_ips` is the correct setting, but the entry should be the narrowest CIDR covering the server. Once set, the list takes the place of the RFC1918 default and is not added to it, so the private ranges used by the other upstream servers must appear too. Here the others all sit in `10.0.0.0/8`:

```yaml
upstream:
  allowed_ips:
    - 10.0.0.0/8
    - 203.0.113.20/32
```

*Note on developer machines.* An engineer testing against a server on loopback does not need the open entry either. This list restates the three RFC1918 ranges and adds loopback:

```yaml
upstream:
  allowed_ips:
    - 10.0.0.0/8
    - 172.16.0.0/12
    - 192.168.0.0/16
    - 127.0.0.0/8       # loopback, for local testing only
```

The `127.0.0.0/8` line is meant for local testing and should stay out of the shared configuration.